Phrases about diagnostic work, namely "media diagnostics", "network diagnostic", "preflight check", "diagnose audio video", "browser compatibility diagnostics" and "diagnostic report", are listed as triggers for one skill in the Zoom plugin in Anthropic's knowledge-work-plugins repository. So are three direct mentions of the SDK: "probe sdk", "zoom probe" and "@zoom/probesdk". All nine belong to probe-sdk, the plugin's background reference skill for preflight diagnostics with the Zoom Probe SDK.